Research Roadmap is an agent in the `legal-clinic` plugin of Anthropic's Claude for Legal repository (anthropics/claude-for-legal). It suggests statutes to check, areas of case law to look into, and search terms to use in Westlaw. The repository describes the output as "leads, not cites": the suggestions are starting points for research and are not citations. The slash command is:

```
/legal-clinic:research-start
```